**Can the token URL on a Claude Tag JWT credential include `?tenant=acme` or point at an IP?**

Neither is allowed. On an `oauth2_jwt_bearer` credential, `token_endpoint` is the required HTTPS URL where the signed JWT is exchanged for an access token. It can't have an IP address, a username, a query or a fragment. A value such as `https://login.example.com/oauth2/token` fits the rules.

You also don't have to add `login.example.com` to `allowed_hosts`, the list of hosts that get the credential. Claude Tag makes the exchange request itself; Claude doesn't send it. These rules belong to the Claude Tag API, which is in beta and limited to Claude Enterprise organizations.